Grab faced a support problem that Anthropic's case study describes this way: traditional support models could not efficiently serve its diverse merchant base while keeping the advice personalized. Small merchants needed different support than more established ones. The super-app's challenge was to democratize enterprise-level account management, making high-quality business recommendations available to every merchant partner, whatever its size, at any time of day, across Southeast Asia's diverse markets and languages.